**I'd like the Action button to launch Claude. I expected a toggle inside the Claude app for that. Where do I actually set it up?**

The setup happens in the iOS Settings app. On iOS 18 and above, you can assign Claude for iOS to the Action button like this:

1. Launch the Settings app.
2. Enter the "Action Button" settings.
3. Keep swiping until "Controls" appears.
4. Click "Choose a Control..."
5. Scroll down the list to "Open Claude."
6. Click back into Settings.

With that done, you hold the Action button (Hold to Open) to access Claude for iOS.